Suppose a customer with their own bucket under Enterprise Frontier Safeguards on Claude Platform realizes they can't get their response file ready in time. The right move is to contact the company that serves them and say that more time is needed, while the window is still open. That window is the 7-day response period of a Safety Case, and the request for extra time has to come before it ends.